Dana runs support operations for a furniture retailer, and her team has an agent set up through the Claude API. A colleague asks her how many versions of that agent exist. She wants a single call that returns them, so that she doesn't have to piece the answer together from old messages.

The beta Agents part of the Claude API reference documents an endpoint for this, named List Agent Versions. It is a GET request, and the path carries the agent's identifier:

```
GET /v1/agents/{agent_id}/versions
```

Dana replaces `{agent_id}` with the ID of her team's agent and sends the request. The endpoint lists the versions belonging to that one agent, because `agent_id` in the path determines which agent is meant. To check a second agent, she would repeat the GET request with that agent's ID in the same position.